When a lawyer uses Claude on a matter with no connection to litigation, the protections to look at are attorney-client privilege, in the cases where it applies, together with the no-training and confidentiality commitments in Anthropic's contract. Anthropic points to these, in a June 2026 view that is not legal advice, because they don't require litigation to exist. The doctrine that usually does require that link, and whose reach differs from one jurisdiction to another, is work-product protection.